How many commits and pull requests did a given developer produce with Claude Code on a given day? For an organization on the Claude Platform, per-user daily figures of that kind, together with sessions, lines of code, tool acceptance and an estimated cost broken down by model, come from one part of the Admin API. That part is called the Claude Code Analytics API.